**Q: Does going through Microsoft Foundry lock me into a special Microsoft client library for Claude? I like poking at APIs with cURL before I write real code.**

No, cURL works. Claude in Microsoft Foundry serves Claude models through Azure-native endpoints and authentication, and you have three ways to call it: direct HTTP requests (cURL included), one of Anthropic's client SDKs, or the `ant` command-line tool. The SDKs are Anthropic's own, and they support Foundry through a platform-specific package or client class. You can explore with raw requests first and adopt an SDK once the application takes shape. Features such as the 1M-token context window are also available on Foundry.